**Claude Artifacts: enterprise controls, editing, and sharing**

Claude Artifacts support CMEK (customer-managed encryption keys), Anthropic said on October 8, 2026, and admins choose which artifact templates their organization uses. A team and Claude can work on the same doc, deck, design, or dashboard. Slides, designs, dashboards, and animations can be shared with people outside the organization, or with anyone who has the link, if the admin allows it.